**`registration_url` in a Zoom create-meeting response**

`registration_url` is the field that holds the registration link for a Zoom meeting created with registration. The meeting lifecycle example in the Zoom plugin (`partner-built/zoom-plugin` in Anthropic's knowledge-work-plugins GitHub repository) reads it straight from the response to the create request. Here `createMeeting` is the example's helper that POSTs to `/users/me/meetings` and returns the parsed JSON, and `meetingWithRegistration` is a `type: 2` meeting object with `approval_type: 0` and `registration_type: 1` in its settings.

```javascript
const meeting = await createMeeting(accessToken, meetingWithRegistration);
console.log('Registration URL:', meeting.registration_url);
```